A news publisher's headline-suggestion service is being moved from one developer's setup to a service account. The new API key is scoped to the whole organization, and the Java developer wonders how Claude Platform will know which workspace a request belongs to.

The request has to say so. When a personal key or a service account key is scoped to the organization, the workspace ID must be sent in a request header named `anthropic-workspace-id`. The Anthropic Java SDK has a per-request option for selecting the workspace, so the choice can be made with each call to the Claude API.

The key itself is supplied as usual, through `ANTHROPIC_API_KEY` with `fromEnv()` or through `apiKey(...)` on the builder:

```java
AnthropicClient client = AnthropicOkHttpClient.fromEnv();
```

The header is an addition to that credential, required here because of the key's organization scope.